A revenue analyst at a software company needs a plugin tailored to pull from customer records, the internal wiki, the company's data store and recorded sales calls. He wants to see which search terms match each of those.

The cowork-plugin-customizer skill in Anthropic's anthropics/knowledge-work-plugins repository maps categories to keywords for `search_mcp_registry`, which searches the MCP directory for connectors. His four categories are:

- `crm`: `["salesforce", "hubspot", "crm"]`
- `wiki-knowledge-base`: `["notion", "confluence", "outline", "wiki"]`
- `data-warehouse`: `["bigquery", "snowflake", "redshift"]`
- `conversation-intelligence`: `["gong", "chorus", "call recording"]`

When it isn't already known which tool a user has, the skill tells Claude to search with the mapped keywords. For his recorded calls, that input looks like this:

```json
{ "keywords": ["gong", "chorus", "call recording"] }
```